**Text between tool calls isn't always a `text` block**

Some Claude API responses carry words between one tool call and the next in a block type of their own. The distinction counts after server-side fallback (beta) hands a stream to another model midway. Ordinary `text` blocks go back on the following turn, but this between-calls text is left out whenever it sits ahead of the last `fallback` block, the handover marker. Filtering code can find it by its type, `connector_text`.